Sending a comment to Claude for moderation takes a single user turn in Anthropic's Python SDK examples. Everything Claude needs, from the text under review to the category list and reply format, sits in one string named `assessment_prompt`:

```python
messages=[{"role": "user", "content": assessment_prompt}]
```

To keep costs lower, the examples choose a Haiku model with `model="claude-haiku-4-5-20251001"`, and they set `max_tokens=200`. Both the binary moderation example and the risk-level example pass these three arguments to `client.messages.create`.